**Looking up applicants and transactions from Claude**

To look up transactions from Claude, a user has a pair of tools, `transaction_list` and `transaction_get`. Applicant lookups have a wider set, with names that point to applicant lists, applicants, status, timeline, AML (anti-money laundering) case and fraud networks:

```
applicant_list
applicant_get
applicant_status_get
applicant_timeline_get
applicant_aml_case_get
applicant_fraud_network_list
```

Both groups come with Sumsub, the Claude marketplace integration that connects to a user's Sumsub account and, by its listing's account, pulls live data in plain language.